After running two requested actions in its browser, a utility-bill lookup service bundles both outcomes into a single reply to Claude. The developer wonders whether one combined answer is enough.

It isn't. With the browser use tool on Claude Platform (`browser_toolset_20260801`), the application returns one `tool_result` for each member `tool_use` block, in a `user` message of its next request. Each result identifies its call through `tool_use_id` and echoes `toolset_name`, whose value is `"browser"`. Leaving a call unanswered makes the API reject the request.

```json
{
  "role": "user",
  "content": [
    {
      "type": "tool_result",
      "tool_use_id": "toolu_01NRLabsLyVHZPKxbKvkfSMn",
      "toolset_name": "browser",
      "content": [{ "type": "text", "text": "Navigated to https://example.com/docs" }]
    },
    {
      "type": "tool_result",
      "tool_use_id": "toolu_01UvHU5cDyTZ2vXKf5wCkPqR",
      "toolset_name": "browser",
      "content": [{ "type": "text", "text": "button \"Search\" [ref_4]" }]
    }
  ]
}
```

The two results above answer a `navigate` call and a `read_page` call.